**Moving from Azure Active Directory B2C to Descope**

Migration from Azure Active Directory B2C (Azure AD B2C) to Descope has its own skill among the authentication skills available for Claude. Whether the question comes from a technical lead still evaluating the change or from the developer performing it, this skill is the intended one. It is called `azure-ad-b2c-to-descope` and is included in the Descope plugin on the Claude marketplace.